**Editing one setting of a Claude Tag domain rule without resending the rest**

Narrowing an allow rule to different paths doesn't require repeating everything else about it. In the Claude Tag API (beta, limited to Claude Enterprise organizations), these rules are a Bundle's domain entries, and anything absent from an update request is left unchanged, even nested fields of the request-selection object. The call is `POST /domains/{domain_id}` under the Bundle's URL, with `match`, `action`, or both. This Python request changes only the paths:

```python
client = anthropic.Anthropic()

domain = client.beta.organization.claude_tag.bundles.domains.update(
    "apr_01Tk7mWb4XcQ9dF2yLs8Vn3e",
    bundle_id="capp_011CZkZjLP1cWxj5EtMmdgbq",
    match={"path_patterns": ["^/docs/"]},
)
```